**How to check payment terms before buying a Claude plan**

These steps follow the terms on Anthropic's pricing page for Claude.

1. **Identify the plan family.** Free, Pro, Max and Ultra are for individuals. Team, self-serve Enterprise and sales-assisted Enterprise are for organizations.
2. **Confirm the billing cycle.** Pro and Team offer a choice of monthly or annual billing. Max and Ultra are monthly only, and both Enterprise plans are annual only.
3. **Match the payment method.** Every paid plan takes a credit card. ACH is accepted only on the two Enterprise plans. Invoicing with net terms is narrower still, since only sales-assisted Enterprise offers it.
4. **Plan for headcount changes.** Team and both Enterprise plans allow seats to be added midterm.
5. **Count any monthly API credits.** This item, marked as new, is worth $200/month on Ultra, $100/month on Max and up to $500/month on Team. It is not part of Free, Pro or either Enterprise plan.
6. **Check for sales-assisted terms.** A buyer who wants AWS Marketplace availability, a trial, consultation, tiered incentives on committed spend, or customer success support at certain spend thresholds needs sales-assisted Enterprise. Team and self-serve Enterprise list "No" for each.
7. **Allow for tax and for change.** Prices shown leave out applicable tax, and both prices and plans are subject to change at Anthropic's discretion.